A hotel concierge agent books a spa visit, orders a taxi and messages the guest in one turn, and its loop executes whatever tool calls it finds. One response holds only the spa booking, which looks well formed.

The tools are strict (`strict: true`), so their input must follow a schema, and this response stopped with `schema_enforcement_failed`. Models later than Claude 5.5 can return that stop reason on the Claude API. The strict call that didn't match is left out, along with every call after it, while earlier calls can stay. The spa booking is such a leftover and must not be run. Discard the response, and run tools only when the stop reason is `tool_use`.

The tool runner in the Python and TypeScript SDKs, the helper that executes tool calls, doesn't run the calls that stay, with some exceptions.